**Showing the author's words beside Claude's**

An editor at a trade magazine fact-checks summaries of company letters. She searches the PDF for sentences from Claude's answer, finds nothing, and wonders whether the figures are sound.

She is searching the wrong string. With citations enabled in the Claude API, each text block holds Claude's wording, while the citation's `cited_text` holds the document's own wording. In the Claude Cookbook's Citations notebook, which uses `claude-sonnet-5-5`, Claude turned Amazon's 2023 segment revenue into a bullet list starting "- North America revenue increased 12% YoY from $316B to $353B". The attached citation quoted the letter's sentence, which begins "By segment, North\r\nAmerica revenue increased 12% YoY from $316B to $353B".

This Python SDK loop prints both versions for comparison:

```python
for content in response.content:
    if hasattr(content, "citations") and content.citations:
        print("Claude:", content.text)
        for citation in content.citations:
            print("Document:", citation.cited_text)
```